Some applications handle `stop_reason: "refusal"` from Claude Opus 5.6 in their own code, resending the declined request to another model. If that hand-written retry goes to Claude Opus 5.5, Claude Opus 5, or Claude Opus 4.8, a feature meant for this case covers it. The feature is named fallback credit, it applies to all three of those models, and it is in beta.